Lucía is writing a deployment pipeline for a media company's sandbox environment. Her draft has a single step that runs Helm and trusts it to set up the target namespace along the way.

With the cma-sandboxes Helm chart, from the Kubernetes recipe in the anthropics/anthropic-cli repository, the namespace is the operator's job. The chart does not create it. It has to exist before installation, and it has to carry this label:

```text
pod-security.kubernetes.io/enforce=restricted
```

So Lucía adds an earlier pipeline stage that creates the namespace and applies the label. That stage is also the place to put the environment Secret, the dispatcher's TLS Secret and the CA ConfigMap into the namespace, since the chart does not make those either. The Helm step then points at the prepared namespace, for example with `--namespace cma`.